Before approving a new add-on for his team, Darnell, an IT administrator at a community college, always asks the same question: how many actions does it offer, and over which parts of the connected service?

For the Make plugin for Claude, the marketplace listing answers by naming 24 tools. Grouped by the prefix of each name, they cover five kinds of Make objects. Ten tools begin with `scenarios_`, two with `connections_`, five with `data-stores_`, five with `data-store-records_`, and two with `teams_`. Scenarios, connections, data stores, data store records and teams are therefore the five object types in the Make plugin's tool list, and Darnell can note the total of 24 in his review, with scenarios as the largest group.